**Q: What is the Nakama? How many agents?**

A: Nakama is the name that Shahboz Ibragimov of Anthropic's Japan team gave to his fleet of agents on Claude Managed Agents. He translates it as "the crew," or more literally the companions you work with. As he described it in October 2026, the fleet has six agents. Five run on schedules: Furiwake, Sabaki, Henji, Shoudan and Nokori. The sixth is a coordinator. Each agent has one clear job, because, in his reasoning, a single responsibility keeps an agent easy to reason about and easy to track, especially when something is off. The names are Japanese because the agents mostly work in Japanese.